To use a Sentry org auth token from a Managed Agents sandbox, an agent can skip MCP and call Sentry's REST API, which does accept those tokens with the `Bearer` scheme. The cost is the loss of all MCP tools, and Seer (Sentry's root cause analysis) goes with them. `sentry.io` must first be added to `allowed_hosts` for the environment. Running `git show 97c825e:managed-agents/sentry/README.md` in anthropics/claude-quickstarts displays an older revision of the Sentry triage quickstart that follows this approach, which stores the token as an `environment_variable` vault credential.